**Q: I'm new to building data packs. If an EBITDA margin works out to 0.15, I assume Anthropic's datapack-builder skill would show it as 15.0%. Have I got that right?**

You have. Rule 3 of the datapack-builder skill, part of Anthropic's Investment Banking plugin, puts rates and ratios in percentage format, using `0.0%` for one decimal place. The display it asks for is 15.0%, and it explicitly rejects 0.15. Margin is one of the terms that trigger the rule; the others are growth, rate, percentage, yield, return, utilization and occupancy. An occupancy figure or a growth figure in the same workbook therefore gets the same one-decimal percentage treatment.